The cold-start-interview skill of the employment-legal plugin, from Anthropic's claude-for-legal GitHub repository, raises restrictive covenants while asking what a company's standard offer letter contains. It points out that these covenants vary by state and offers one contrast as an example: according to the skill, non-competes are "unenforceable in California, fine in Florida." The remark appears among the hiring questions asked when the user has uploaded no templates.